**Missing reasoning, short token counts and a `404`: one shared cause**

These symptoms can come from the same event in a Claude API conversation: earlier thinking blocks vanish so that a model like `claude-opus-5-6` replies without them, token counting omits those blocks, and continuing a message thread fails with `404`. Check whether the `anthropic-user-profile-id` header changed between turns. Replacing, removing or newly adding a `passthrough` user profile ID, the type used for a company buying API access from you, triggers these effects. Keeping that ID constant across all of the conversation's requests, token counts among them, avoids the switch.